**Q: New version usually means new price. Should I budget more for the newest Claude Sonnet and Claude Opus than for the 5.5 versions?**

No. On the Claude API, both 5.6 models kept their predecessors' prices. Claude Sonnet 5.6, the current Sonnet, costs $2 per million input tokens (MTok) and $10 per million output tokens, with cache reads at $0.10, exactly like Claude Sonnet 5.5. Claude Opus 5.6, the current Opus and the default model, costs $4 input and $20 output per MTok, with cache reads at $0.20, exactly like Claude Opus 5.5.

The two 5.6 models also match on limits: each has a 1M context window and 128K max output, and each defaults to effort `medium`.